**Will a long endpoint or a 21st server fit?**

A twenty-first Model Context Protocol (MCP) server does not fit on one agent in Claude Managed Agents (beta), because the limit per agent is 20. A long endpoint fits as long as it stays within 2,048 characters. The first number bounds the entries of the `mcp_servers` array given at agent creation, and the second bounds the `url` field within each entry. On Amazon Bedrock, server URLs give way to AgentCore Gateways.